**The `$schema` line in Claude Code settings files**

`$schema` points a Claude Code settings file at the published JSON schema for Claude Code settings. With that line in place, VS Code, Cursor and any other editor that supports JSON schema provide autocomplete and inline validation:

```json
{
  "$schema": "https://json.schemastore.org/claude-code-settings.json"
}
```

The schema can lag behind the newest CLI releases. A validation warning on a recently documented key therefore doesn't mean that your configuration is invalid.